An elevator-repair company's technicians query a Claude-powered troubleshooting bot, and last Tuesday it gave a confusing answer. The developer has heard that copies of requests may now be kept and assumes he can simply open that exchange.

Whether he can depends on two conditions. With access to Enterprise Frontier Safeguards (EFS, a beta on Claude Platform), workspaces configured to retain data may keep copies of API requests and responses, in Anthropic-managed storage or the company's own bucket. The company's team can read a copy only if it has connected **Safety Case and Transcript storage**, or if Anthropic has flagged that copy for the company's review. A copy existing is not enough. Since he can't count on a flag for an ordinary exchange, connecting **Safety Case and Transcript storage** is the route within his team's control.